**ClassDojo and the Problem of Teacher Workload**

ClassDojo is an education company based in North America. Anthropic's case study classifies it as a small company and describes how it uses Claude, through the Claude Platform, to power AI teaching assistants. Its audience is large: the case study puts ClassDojo's reach at 45 million kids, families and teachers across 180 countries.

The company traces its AI work to what it hears from classrooms. Brendan Kereiakes, Product Lead for Core, Growth & Teacher AI at ClassDojo, said, "We talk to teachers every day and one thing is clear—they're overwhelmed and under-supported." When ClassDojo examined where teachers' time was going, Kereiakes said, three activities stood out as the major drains: lesson planning, developing behavior interventions, and writing communications, both internal ones and messages to parents. He added that many teachers report spending half their time on paperwork instead of instruction, which leads to twelve-hour workdays and burnout.

The results reported for ClassDojo fall into similar categories. According to Anthropic's case study, ClassDojo with Claude helps teachers in 90% of US elementary schools save hours each week on instructional content, behavior management and administrative work. The 90% figure refers to elementary schools in the United States, while the 45 million figure counts users in all 180 countries.

ClassDojo places this work under its stated mission, "to give every child on Earth an education they love." The company envisions an educational future in which AI closes opportunity gaps and makes high-quality learning accessible to all.